**When an MCP client federates many servers**

Loading all tools at the start is the straightforward way for an AI application to prepare for a conversation: it requests the tool list of each connected Model Context Protocol (MCP) server and merges the answers. A client that brings together many servers does not have to work this way. Such a client can avoid pulling in every tool upfront by using the technique that MCP calls progressive tool discovery.